Base pricing for Claude Opus 4.8 is $5 per million input tokens and $25 per million output tokens, so an output token costs five times as much as an input token. The Batch API applies a 50% discount to both directions. Batched Claude Opus 4.8 requests therefore work out to $2.50 per million input tokens and $12.50 per million output tokens.